Small tool calls that recur in the same chain are a signal worth noting in a high-volume Claude agent. The test is whether the chain could run as a single batch. If so, Claude can write it as one script for Anthropic's code execution sandbox, reducing the roundtrips of `tool_result` blocks that carry tool outputs. In the suggested rollout on Claude Platform, this comes up as step four, something to consider once the pattern appears, under the name programmatic tool calling.